The owner of a dental office in Oregon has a contractor's note that says "SPC or LVP for the hallway" and a photo of a porcelain floor she admired elsewhere. She wonders whether her request is something Claude's flooring plugin is built to handle.

It fits `flume-search`, a component of the Flume plugin for Claude. That component is meant to be used when someone wants to buy, source or price ceramic or porcelain floor and wall tile or vinyl flooring for any project in the US. Its description names four vinyl types, LVT, LVP, SPC and WPC, so both abbreviations on her contractor's note are covered. It also includes requests for tile or vinyl that looks like a photo, which covers the porcelain floor in her picture.